**Who holds the conversation?**

In the Claude Messages API, the default answer is the application. The API is stateless unless you opt into something else, which means that a request knows only what its own `messages` list contains. To ask a tenth question, a program sends the nine earlier exchanges along with it.

Growing that list follows a fixed rhythm. When a response arrives, its `content` is copied, untouched, into a new entry whose role is `assistant`. The person's next input is then added as a `user` entry, and the whole list goes out in the following request.

This arrangement matches what the Messages API is: direct model prompting access. It is the option Anthropic positions for custom agent loops and fine-grained control, as opposed to Claude Managed Agents, a pre-built agent harness aimed at long-running and asynchronous work.

Message threads, a beta feature, change what travels over the wire. With a thread, the API can hold the conversation, and each later request contains only the messages that are new. A thread is best-effort and short-lived, however, and two clocks apply to it:

- **5 minutes:** expect the thread to expire this long after the last response that the API stored.
- **1 hour:** every thread is deleted by the API no later than this after its last use.

Because of those limits, an application that uses threads continues to store the complete conversation itself.